A wedding photographer in the United States discovers her images on a venue's website. She never registered them and wants her letter to threaten a lawsuit and big damages. Her attorney hesitates.

The cease-desist skill in Anthropic's ip-legal plugin (claude-for-legal repository) explains the hesitation. It notes that US suits require registration for filed claims, and that statutory damages and fees require pre-infringement registration. So when send mode records an unregistered copyright, the skill has Claude attach this flag:

"We may not be able to file suit on an unregistered US copyright without registering first — `[SME VERIFY]` before the letter threatens litigation."

The `[SME VERIFY]` tag marks the point to be checked before the cease-and-desist letter threatens litigation. For the photographer, the registration question gets checked first, and the draft remains subject to attorney review.